The Video SDK session lifecycle reference is a file in the partner-built Zoom plugin, a Claude plugin kept in Anthropic's knowledge-work-plugins repository on GitHub for planning, building and debugging Zoom integrations. Titled "Video SDK Session Lifecycle (Join, Stream, Render, Leave)", it opens with a diagnosis: many "video not showing" and "audio not starting" threads about the Zoom Video SDK are caused by calling APIs out of order. The reference then gives the canonical order of calls, which runs from creating the client through to leaving the session.